**Can Claude pull numbers from a workbook that's just saved on my drive?**

*I'm building a PowerPoint deck with Claude and want last quarter's figures from an Excel file. The workbook is closed. Can Claude grab the data anyway?*

No. When Claude works across Microsoft 365 apps through the Claude for M365 add-ins, reading in one app and editing in another, it reaches only files that are currently open in Excel, PowerPoint, or Word. The limit covers both reading and writing, so a closed workbook is out of reach. Open it in Excel yourself, with the Claude add-in open and "Let Claude work across files" turned on, then ask again. Working across apps requires a paid plan (Pro, Max, Team, or Enterprise) and signing in directly with your Claude account.